Kofi administers Google Workspace for a university research lab. The engineer deploying the lab's Claude apps gateway asks him what to prepare so that the gateway can find out which Google groups each person belongs to.

The gateway does this through the `google_groups` block under `oidc` in `gateway.yaml`, which queries the Admin SDK Directory API because Google's id_token has no groups claim. Kofi supplies two things. The first is a service-account key file with domain-wide delegation on the scope `https://www.googleapis.com/auth/admin.directory.group.readonly`; its location goes in `service_account_json_path`. The second is a Workspace administrator for the service account to impersonate, set in `admin_email`. The Directory API requires a real admin subject, so this address must belong to an actual administrator.

```yaml
oidc:
  google_groups:
    service_account_json_path: /etc/gateway/google-sa.json
    admin_email: admin@example.com
```